Reading Agent Skills from `skill://` resources on a Model Context Protocol (MCP) server, and showing them next to skills stored on the local filesystem, was tried out in several host applications. Three prototypes have pull requests, for codex, fast-agent and gemini-cli. A fourth, for Claude Code, had been built inside Anthropic and was reported as not yet public. This roster of prototype hosts appears in the Skills Extension proposal, SEP-2640, which dates from 2026-04-23.